**Names that moved and interfaces that stayed: the Claude brand consolidation**

A developer platform has two kinds of surface. People read and click one kind: the console, the documentation, the help site. Programs depend on the other kind: endpoints, headers, environment variables and client libraries. When Anthropic unified its developer offerings under the Claude brand on September 16, 2025, only the first kind changed.

Three properties received new names and addresses that day.

| Earlier name and address | Name and address from September 16, 2025 |
|---|---|
| Anthropic Console, console.anthropic.com | Claude Console, platform.claude.com |
| Anthropic Docs, docs.anthropic.com | Claude Docs, docs.claude.com |
| Anthropic Help Center, support.anthropic.com | Claude Help Center, support.claude.com |

The Console's move came with a transition period. Both addresses were to serve the Claude Console until January 12, 2026, after which console.anthropic.com would send visitors to platform.claude.com automatically.

For the documentation, the September address was an intermediate stop. On November 19, 2025, a new documentation platform launched at platform.claude.com/docs, placing the docs side by side with the Claude Console for a unified developer experience. The docs.claude.com site was set to redirect to it. The sequence across 2025 was therefore docs.anthropic.com, then docs.claude.com, then platform.claude.com/docs.

On the programmatic side, the consolidation altered nothing. API endpoints, headers, environment variables and SDKs remained the same, and an integration written before September 16, 2025 continued to work without an edit. A team that met the new names in its browser had bookmarks and prose to refresh at its own pace, and no Claude API code to rewrite on account of the rebrand.